A call-center quality tool draws a timeline of each agent run, with one bar per call to the model and failed calls in red. The developer pairs starts with ends by their order of arrival and guesses at failures from low output counts.

Claude Managed Agents removes both guesses. The `span.model_request_end` event includes `model_request_start_id`, which holds an event ID, and a boolean `is_error` flag, alongside its own `id` and `processed_at` timestamp. This example omits the event's `model_usage` token counts:

```json
{
  "type": "span.model_request_end",
  "id": "sevt_456",
  "is_error": false,
  "model_request_start_id": "sevt_123",
  "processed_at": "2026-04-07T04:11:32.189Z"
}
```

The event's own ID is `"sevt_456"`, and `"sevt_123"` is the separate ID in `model_request_start_id`. The timeline can match bars on that field, end each bar at `processed_at`, and pick the color from `is_error`.